**Q: We already validate schemas and cap input length for our agents. I assume the next step up in Anthropic's Zero Trust guide is scanning for known injection patterns. Is that right?**

Yes. Schema checks and length limits are the Foundation tier of input sanitization in Anthropic's "Zero Trust for AI agents" guide. The next tier, Enterprise, which the guide says most organizations with significant deployments should target, is content filtering with known attack pattern detection. It calls for deploying pattern matching for known injection techniques, filtering encoded payloads, and blocking inputs that contain suspicious instruction patterns. Timing matters: the matching and filtering take place before the data is passed to the agent. According to the guide, this will catch more sophisticated injection techniques than the basic checks do.